**Q: Hi! An environment I was using for Claude Managed Agents has vanished, and I've been scrolling through CloudTrail Management events for an hour. Where would the deletion be, and what permission did the person need? We're on Claude Platform on AWS.**

You're searching the wrong event type. AWS CloudTrail classifies every environment route as a Data event, and that includes all the work routes under `/v1/environments/{id}/work`.

Deleting is `DELETE /v1/environments/{id}`, authorized by the IAM action `DeleteEnvironment`. Check for archiving too, which is a different call: `POST /v1/environments/{id}/archive` under `ArchiveEnvironment`. The rest of the lifecycle is `CreateEnvironment` for `POST /v1/environments`, `ListEnvironments` for `GET /v1/environments`, and `UpdateEnvironment` for `POST /v1/environments/{id}`.